**Fetching issues from the Linear GraphQL API**

*Q: A teammate told me I can look up a Linear ticket by "ENG-123" without finding its UUID first. True? What other ways are there to read issues?*

Your teammate is right. `issue(id: "ENG-123")` works because `issue(id:)` accepts either a UUID or the human identifier. The linear-api skill's reference in anthropics/claude-tag-plugins lists several ways to read more than one. `issues(filter, orderBy, first, after)` lists issues across the whole workspace. Your own issues come from `viewer { assignedIssues(...) createdIssues(...) }`. For a narrower scope, `team(id) { issues(...) }`, `project(id) { issues(...) }` and `cycle(id) { issues(...) }` return the issues of one team, project or cycle.